**So I figured every tool in the Coralogix plugin for Claude works on our own telemetry, you know, logs, metrics, incidents and so on, and none of them are for reference material. Am I right about that?**

Not quite. Four of the 16 tools on the Coralogix plugin's Claude marketplace listing are for reading documentation and guidelines. They are `read_dataprime_intro_docs_v1`, `read_metrics_guidelines_v1`, `read_rum_log_intro_docs_v1` and `read_rum_sdk_docs_v1`. All four names begin with `read_` and end in `_v1`. Three of them carry `docs` in the name, and the fourth, `read_metrics_guidelines_v1`, carries `guidelines`. They sit alongside the plugin's data tools, such as `get_logs_v1` for logs, `get_traces_v1` for traces and `list_incidents_v1` for incidents.